An administrator at a regional hospital supplier tries to remove a salesperson's individual Claude spending cap using an Admin API credential. The request is refused with HTTP 403, and he spends a while rechecking the ID he typed.

The response body explains more than the status does. On the Claude API's beta Delete Spend Limit endpoint, `DELETE /v1/organizations/spend_limits/{spend_limit_id}`, the field `error.details.error_code` names the cause, and his reads `spend_limits_admin_api_writes_not_enabled`. That code, which comes with status 403, means the organization cannot retrieve, set or delete spend limits with an Admin API credential.

The condition concerns the organization and the kind of credential, not the particular limit he chose. Despite the word "writes" in its name, it covers retrieval too. Because the endpoint's other code, `sandbox_egress_restricted`, also uses 403, reading the code is how he identifies this case.